**TTL expiry for webhook subscriptions in MCP Events**

TTL expiry is the mechanism that removes orphaned webhook subscriptions in the Model Context Protocol Events extension proposal, SEP-3415 (created 2026-10-05). A webhook subscription lives under a time-to-live that the client refreshes, so one left behind by a crashed client lapses without any server-side listing method. There is one exception. No-expiry subscriptions never lapse by TTL, so the server that granted them is responsible for their cleanup, which it performs through failure-based collection. Accepting that duty is part of granting a no-expiry subscription.